A solo founder builds a coaching app in which each coach signs in with their own Zoom account. When the app requests a coach's profile by email address, Zoom replies that no such person exists, although the coach has just logged in.

For a "404 User not found" error from the Zoom REST API, the common-fixes table in the partner-built Zoom plugin (anthropics/knowledge-work-plugins) says to check how the `me` keyword is used and to use `me` for User OAuth apps. The keyword goes in the URL path in place of a `userId`. The plugin names using a `userId` with a User OAuth app as the cause of Zoom error 1001, and shows both forms:

```javascript
// WRONG (User OAuth app)
fetch('https://api.zoom.us/v2/users/user@example.com', {
  headers: { 'Authorization': `Bearer ${userToken}` }
});

// CORRECT (User OAuth app)
fetch('https://api.zoom.us/v2/users/me', {
  headers: { 'Authorization': `Bearer ${userToken}` }
});
```